Refused requests from Anthropic to your IAM roles don't always signal a problem with customer-owned Amazon S3 storage under Enterprise Frontier Safeguards (beta). Look at the external ID and the source identity, which labels the type of work. If both are right, meaning the external ID is yours and the role accepts that source identity, the refusal shouldn't have happened, and an AWS organization policy might be blocking Anthropic. If either value is absent or incorrect, refusing is what the role must do. Requests like that are part of **Test setup** and the daily check.